**Q: `message["content"]` is how I expected to read Claude's reply, since I sent my request as dictionaries. Isn't the response a dict too?**

Requests and responses use different types in the Anthropic Python SDK. Nested request parameters are `TypedDict`s, which is why you write each message as a dictionary. Responses are Pydantic models, read through attributes such as `message.content`. When you do want a dictionary or JSON, the model has a helper method for each:

```python
from anthropic import Anthropic

client = Anthropic()
message = client.messages.create(
    max_tokens=1024,
    messages=[{"role": "user", "content": "Hello, Claude"}],
    model="claude-opus-5-6",
)

data = message.to_dict()  # dictionary
json_str = message.to_json()  # JSON string
```

`to_dict()` gives you the dictionary form that you had in mind, and `to_json()` returns a JSON string.